No `tool_result` block is ever built by the application for four of the tools on the Claude API. A developer who wants Claude to search the web, for instance, enables `web_search` in the request and leaves the execution to Anthropic. `web_fetch`, `code_execution` and `tool_search` work in the same way. Because Anthropic runs their code, these four are known as server-executed tools.